**Hooks in the Claude Agent SDK**

Hooks in the Claude Agent SDK are callback functions that execute your own code whenever a particular agent event occurs. Examples of such events include a tool being called and the agent's execution stopping. Through hooks, an application intercepts the agent at key execution points and customizes how it behaves there. Hooks can be registered in both the Python SDK (`claude_agent_sdk`) and the TypeScript SDK (`@anthropic-ai/claude-agent-sdk`).